**Thinking block clearing and compaction summaries**

Thinking block clearing, part of `context_management` in the Claude API, needs thinking to be on and returns a 400 error when it is off. Compaction relates to thinking in another way. Whether it comes from the `compaction` field or from a `compact_20260112` edit, its summary call follows the `thinking` setting of the request and stays within `max_tokens`.